**Our key went into Claude Enterprise in November 2026; a sister org added theirs in January 2027. Do both have the same hole in search?**

No. December 10, 2026 is the cutoff. Your customer-managed encryption key (CMEK) was added before that date, so content added from your key setup up to December 10, 2026 might be absent from search results until it's next updated.

The sister organization added its key after the cutoff, so that window doesn't apply to it. One smaller gap is common to both organizations: content added on the day the key was added might also be missing from search until its next update.